**Two orderings that a Claude cost grid does not guarantee**

Picture the configurations of a Claude app as a grid in which each row is a model tier and effort rises from left to right. It is tempting to read the grid as sorted, with scores climbing to the right and cost climbing upward. Measurements on evals contradict both readings.

Consider effort first. The curve relating effort to score belongs to a particular model family, and it is not always monotonic. In one measured family, medium effort outscored high effort. Another measured curve had a knee, a bend that stays invisible when only the endpoint effort levels are sampled. A curve observed for one family therefore should not be assumed for another.

A rightward step may also do nothing at all. The test is realized thinking tokens, meaning the thinking the model actually produced. When a higher effort setting leaves that count unchanged, the effort dial is dead for that family. The remaining cells to the right are then the same cell at a higher price, and the row counts as exhausted. This check comes before any result is credited to the added effort.

The vertical ordering is no safer, because neighbouring tiers have overlapping measured cost bands. One program ran the top tier at low effort twice and compared its per-run cost with the mid tier at medium effort. One draw landed below that cell, at roughly 0.8× its cost, and the other landed above it, at roughly 1.5×. The top-tier cell solved more cases in both draws. The mid-tier figure came from a single draw, so the ratios show overlap and do not establish which cell is cheaper. Tier order cannot be trusted to give cost order, and cells have to be measured on the app's own eval.